**How the Microsoft 365 connector decides what Claude can see**

Claude's Microsoft 365 connector links a Claude account to a Microsoft account so that Claude can search and analyze its data. With a work or school account, the governing rule is that Claude mirrors your existing Microsoft 365 permissions.

Shared mailboxes show the rule at work. Claude can search any shared mailbox that you have delegate access to. This covers full-access shared mailboxes and also folder-level delegation, such as an arrangement in which you can see only the inbox of another mailbox. The practical test is simple: if you can open the shared mailbox in Outlook, Claude can search it.

Private Teams channels follow the same logic. A private channel that you belong to is searchable. A private channel that you are not a member of is out of Claude's reach.

On Enterprise plans, one control can make Claude's view narrower than yours. An organization may block some Microsoft Purview sensitivity labels in Claude. The connector then refuses any file or email that carries a blocked label, and any file or email whose label can't be determined, even when you can open the item in Microsoft 365. Mail folder lists leave those emails out.

A personal Microsoft account has a smaller scope from the start. It doesn't include SharePoint, Teams, meeting summaries, inbox rules, automatic replies, shared mailboxes, shared calendars, or finding times when other people are free. Shared drives and team sites aren't searched either. Claude searches your own OneDrive, including shared items that you've added to it.